"Find similar" language is the recommended phrasing for pattern matching when prompting Claude through its Databricks integration. A user gives Claude a reference item and asks for others like it, as in "Find feedback that mentions issues like this complaint." The integration can connect to AI Search (formerly Vector Search), which uses semantic indexes built on an organization's documents and datasets, so Claude can locate conceptually similar content even where exact keywords don't match.